A token-budget thinking request that still succeeds isn't necessarily the right one to keep. Claude Sonnet 4.6 and Claude Opus 4.6 run extended thinking for `thinking` type `"enabled"` in the Messages API, but it is deprecated on them; they have thinking off by default and accept `"disabled"`. Claude Mythos Preview runs extended thinking too, though it thinks adaptively by default and returns a 400 error for `"disabled"`. Since each of these models also supports adaptive thinking, the rule for models that take both types applies: send `{"type": "adaptive"}`.